A freelance marketplace screens client messages with Claude, and its developer has written a cleanup routine that hunts for curly braces and trims backticks before parsing each reply. The moderation examples in Anthropic's guide have no such step, because the prompt asks for a parseable reply.

Both Python examples, `moderate_message` (yes/no verdict) and `assess_risk_level` (0 to 3 score), include two instructions: "Respond with ONLY a JSON object" and "Do not include markdown formatting or code fences in your response." The code then picks the first block in `response.content` whose `type` is `"text"` and hands its `.text` directly to `json.loads`:

```python
# assessment_prompt contains both instructions and the JSON format
response = client.messages.create(
    model="claude-haiku-4-5-20251001",
    max_tokens=200,
    messages=[{"role": "user", "content": assessment_prompt}],
)
text_block = next(block for block in response.content if block.type == "text")
assessment = json.loads(text_block.text)
```

The developer adds both sentences to the marketplace's prompt and parses the reply the same way.